**`input_tokens` is the uncached remainder**

In a Claude API response to a request with prompt caching, `input_tokens` is a partial count. It includes only what follows the last cache breakpoint, meaning tokens that were not read from the cache and were not used to create an entry. It does not represent everything that was sent. When caching works well, the value is typically far below the total input, and reading it correctly matters for understanding both costs and rate limits.